**Scheduled agent opens a PR, then posts the link. How should each run begin?**

*It's a weekly job on Claude Managed Agents. The posting step makes me unsure whether an outcome still fits.*

Begin with `user.define_outcome` and a drafted starter rubric, which gives the grader criteria for scoring what the run produces. In a Managed Agents scheduled deployment (beta, `managed-agents-2026-04-01`), that's the default whenever a run's job is a single deliverable, such as a PR, a weekly report, a findings file or a dataset. Sessions use the same default. Posting or emailing the result afterwards doesn't change the choice, because the run still produced the PR. Put the event in the deployment's `initial_events`.